**License for the Anthropic Terraform provider? One license for everything, or mixed?**

Mixed. The Anthropic Terraform provider, in the repository anthropics/terraform-provider-anthropic, is licensed under the Apache License, Version 2.0, except for files whose header names another license. Its README describes two such groups. Files with HashiCorp's copyright header are licensed under the Mozilla Public License 2.0. Files with the Go Authors' copyright notice contain code adapted from the Go standard library, which is under a BSD 3-Clause license. To find out which terms cover a given file, read its header. For the Apache license, the README points to the repository's `LICENSE` file.